Who is responsible when content comes down after a DMCA takedown and its owner never gets notice or a chance to counter? The complaint lies with the hosting platform, whose compliance with §512(g) is in question, and it stands apart from any dispute with the notice's sender. That is how the point is treated in `/ip-legal:takedown --respond`, the mode for triaging received takedowns in the takedown skill of the ip-legal plugin, which Anthropic publishes in its claude-for-legal repository.